A university department has shared Windows PCs, a few Arm-based Windows laptops and a row of Ubuntu workstations. The technician wants everyone who uses a shared PC to get Claude without installing it individually, and she needs the right file for each kind of machine.

On Windows, Claude Desktop on third-party (3P) installs from an `.msix` package that supports per-machine provisioning for enterprise deployment. Installing it requires administrator rights. There is one download for x64 and one for arm64:

```
https://claude.ai/api/desktop/win32/x64/msix/latest/redirect
https://claude.ai/api/desktop/win32/arm64/msix/latest/redirect
```

The shared PCs get the package that matches their CPU architecture, and the Arm laptops get the arm64 one. On Linux, where support is in beta, the installer is a `.deb` that she installs with `apt` from Anthropic's repository. The workstations need Ubuntu 22.04 or later.